Parcel-tracking messages at a courier company are drafted by Claude Opus 5. The company is consolidating its services on Amazon Bedrock, and an engineer copies the model name `claude-opus-5` from the old Claude API code into the new settings, assuming the string carries over.

On Amazon Bedrock, Claude Opus 5 has a prefixed model ID, which is the string that tells the platform which model to call. There are two, depending on the Bedrock platform in use:

| Platform | Model ID |
| :---- | :---- |
| Amazon Bedrock | `anthropic.claude-opus-5` |
| Amazon Bedrock (bedrock-runtime) | `global.anthropic.claude-opus-5` |

The engineer should first confirm which of the two the courier service calls, then replace the plain name with the matching ID. Claude Platform on AWS is a separate platform, and it does use the plain `claude-opus-5`.